**Before I run MCP Tunnels with Docker Compose, how locked down are the containers out of the box?**

The reference `docker-compose.yaml` for MCP Tunnels (private beta) hardens all three services, `setup`, `cloudflared` and `mcp-gateway`, with the same block:

```yaml
user: "65532:65532"
read_only: true
security_opt:
  - no-new-privileges:true
cap_drop:
  - ALL
```

That gives you non-root execution as UID 65532, a read-only filesystem, no privilege escalation and no Linux capabilities. Each image is also pinned by SHA256 digest. The two long-running services, `cloudflared` and `mcp-gateway`, add `restart: unless-stopped`, which the one-time `setup` service lacks. Because this is a reference deployment, you are responsible for adapting it to your organization's security requirements.